`mint-key` is the `cma-server-admin` subcommand that issues a fresh environment key, the credential that a worker authenticates with in self-hosted Claude Managed Agents. After a database restore, use it when a key that you created for your own workers is missing. Keys created later than the backup do not survive the restore. Run it from the old archive's top directory, put the environment's ID after `-env`, and hand the new key to those workers.

```bash
echo "$ANTHROPIC_API_KEY" | ./cma-server-admin mint-key \
  -base-url http://127.0.0.1:8400 -env env_01595EKxaaTTGwwY3kyXdtbs -key-file -
```